**Can a Claude Code hook filter on a tool's arguments, and not only on which tool ran?**

Yes. Put an `if` field on the hook handler. A hook is an action that Claude Code runs at a set point in its lifecycle, and `if` uses permission rule syntax to filter by tool name and arguments together. What a pattern in parentheses matches depends on the tool:

- `Bash`, `PowerShell`, `Monitor`: the command, as in `Bash(git *)`
- `Read`, `Edit`, `Write`, `NotebookEdit`: the file path, as in `Edit(*.ts)`
- `Grep`, `Glob`: the call's `pattern` argument

For any other tool, give the tool's full name alone and inspect the input in your script. The field works only on `PreToolUse`, `PostToolUse`, `PostToolUseFailure`, `PermissionRequest`, `PermissionDenied` and `PreSkillShellCommand`, and the filter is best-effort.